**Q: I'm new to evals. How do I work out what one run of my Claude eval costs without just guessing?**

Build the figure from real token counts. Open a recent results file; if you have none, run a small sample to produce one. Add up the `usage` fields, which hold the token counts, over all the cases. If the eval is model-graded, meaning a judge model scores the outputs, count the judge's calls in the sum too. Then multiply the totals by the per-token prices for your provider. The result is the cost of one pass over the eval set at one rep (a single repetition of each case), which is the unit for budgeting a whole hill-climb loop.